`always_ask` is the Claude Managed Agents permission policy that stops a session on a tool call until someone confirms it. The README of Anthropic's assistant-ui quickstart (claude-quickstarts) advises matching the policy to the surface. It uses `always_ask` for `bash` because a human is at a keyboard to answer. A scheduled or headless deployment wants `always_allow`, or bash turned off; otherwise the session parks forever, waiting for a click that never comes.